Choosing between two Claude Cookbook recipes on compaction, the practice of summarizing a long Claude conversation so it stays within context limits, comes down to the kind of app and who controls the process. An agentic workflow that should have compaction handled automatically through the SDK is served by Automatic Context Compaction. A conversational application whose developer wants manual control over summarizing is better matched to "Session memory compaction," the Python recipe published in January 2026.